Two symptoms point to header code that needs editing after an upgrade from 0.x to the `anthropic` Python SDK 1.x. In the first, a value disappears because the code spelled one name in two casings and relied on both lines going out; a single comma-joined value restores both. In the second, an error is raised for a value of type `bytes`, which `.decode()` resolves. The remaining header code can usually be left alone.

```python
client.with_options(default_headers={"X-Label": "red,blue", "X-Key": key_bytes.decode()})
```